**Keeping the best attempt when re-running failed cases**

*We're adding automatic re-runs to our Claude app eval. I assumed we'd just keep whichever attempt scored highest. Standard practice?*

That isn't the recommended default. A runner that can re-run a failed case needs an explicit rule for which attempt's grade, transcript, and usage end up in the results, so settle that rule before shipping the feature.

The default is strict per-attempt scoring: a case that passed only on retry counts as a fail. You can choose a more lenient rule, but it should be a deliberate decision by whoever owns the eval. Count every attempt in cost, including the ones whose grade isn't the one reported.